**Password vaults and browser profiles inside a sandboxed Windows session**

Data from 1Password, Bitwarden, KeePass and KeePassXC is excluded when Anthropic Sandbox Runtime (srt) makes a user profile readable to sandboxed commands on Windows (alpha). Thunderbird, SeaMonkey and Firefox profile directories are excluded as well, as are Opera's directories. For Chrome, Edge and Brave (all channels), plus Chromium, Vivaldi and Yandex Browser, the excluded location is `User Data`. The rule also reaches `EBWebView` directories found under `%LOCALAPPDATA%\<app>` or `%LOCALAPPDATA%\Microsoft\<app>`. Each of these carries an explicit deny for the sandbox group as a protected path of the profile read grant.